**What a listing tells you about each memory on Amazon Bedrock**

Even with `content` left `null` by the default view, a listed memory carries useful metadata. In the example response for List Memories (Claude API beta, Amazon Bedrock), `path` gives a location such as `/preferences/formatting.md`, `created_at` and `updated_at` give timestamps, and `content_sha256` and `content_size_bytes` describe the content. Three fields hold identifiers: `id` (`mem_...`), `memory_store_id` (`memstore_...`) and `memory_version_id` (`memver_...`). The object with these fields is a `memory` item, marked by `"type": "memory"`.